**OS notifications for Code sessions in Claude Desktop**

An OS notification from the Claude desktop app tells you that a Code session has finished a task. The app sends it when you aren't currently viewing that session. Sessions that belong to a project are the exception: for those, you receive the project's notifications instead of this one.